`_additionalBodyProperties()` gives access to the undocumented body properties of a built params object in the Anthropic Java SDK for the Claude API. It has two counterparts: `_additionalHeaders()` for undocumented headers and `_additionalQueryParams()` for undocumented query parameters. All three are called on the finished object, such as a `MessageCreateParams`, and expose values that were added to its builder with `putAdditionalBodyProperty()`, `putAdditionalHeader()` and `putAdditionalQueryParam()`, which should only ever receive trusted input data.

```java
params._additionalBodyProperties();
params._additionalHeaders();
params._additionalQueryParams();
```